**A well-formed input that points outside the project**

The value `"../../other/config.txt"` is a perfectly valid string, so it passes a schema that declares `path` as `{"type": "string"}`. Written as given, it would land outside the working directory. Since file paths in Claude API tool calls come from the model, Python code treats them as untrusted and resolves them against a fixed directory first. This step is path validation: confinement to a project root.

```python
from pathlib import Path

ROOT = Path.cwd().resolve()
target = (ROOT / path).resolve()
if target.is_relative_to(ROOT):
    target.write_text(contents)
```